Rui is building a web chat front end and hard-codes a menu of slash shortcuts, which drifts out of date whenever a teammate adds one. The Claude Agent SDK can supply the menu instead.

When a session starts, the `system/init` message carries a `slash_commands` field naming the commands available in that session. It mixes built-in commands, bundled skills included with Claude Code, your user-invocable skills, and `.claude/commands/` files:

```text
["clear", "compact", "context", "usage", "code-review", "verify", "security-check", ...]
```

The SDK can dispatch commands that work without an interactive terminal. Those needing one, such as `/theme` and `/terminal-setup`, are left off the list. If Rui's sessions configure MCP servers, they can also expose MCP prompts as commands.